**Copying: when it begins on Compose, Kubernetes, and your own workers**

Copying moves attached files into sandboxes and agent output back out on self-hosted Claude Managed Agents. Its starting point depends on the deployment:

* **Docker Compose:** it begins once the Files API (preview) is turned on.
* **Kubernetes:** turning on the Files API isn't enough, and copying has to be turned on too.
* **Workers that you start yourself:** these need some other way to move data in and out.